On the last day of September, the owner of a bike repair shop has an accountant waiting and books that do not match what actually moved through the business. The `/close-month` workflow in Claude for Small Business is meant for this month-end job. He can type the command or simply ask Claude to "close September."

Claude reconciles his books, which means checking the records against every place money moves: sales settlements, card spend, and payroll. Where something fails to match, Claude flags the mismatch down to the transaction, so he can see which entry to look at. It also writes a plain-English P&L (profit and loss statement) and creates a close packet for him to hand to his accountant.